Lucía leads a team that has just kicked off an automated build at nine in the morning. She wants to know how long the agent may keep working and how often she can expect new code and pictures of its progress.

Three variables answer her in the Long-Horizon Coding Agent Demo, the archived Anthropic repository built for AWS re:Invent 2025. `SESSION_DURATION_HOURS` is the maximum agent session length and defaults to `7.0`. `PUSH_INTERVAL_SECONDS` controls how often commits are pushed, and `SCREENSHOT_INTERVAL_SECONDS` controls how often screenshots are captured. Both intervals default to `300`, which is five minutes.

With the defaults, then, the session lasts seven hours at most, and Lucía can follow progress through commits on the `agent-runtime` branch. Any of the three can be overridden on the command line, as with `SESSION_DURATION_HOURS=2.0` appended to `make launch`.